After copying a few commands from a team chat thread into his deployment checklist, Diego, a site reliability engineer, invokes it in Claude Code and is told that no shell command in the skill was run. At a glance the commands look ordinary.

His checklist is a Claude Code skill with injected commands, which are shell commands written as `` !`<command>` `` (or in a fenced block opened with ` ```! `) that execute before the skill content reaches Claude. The message takes the form `No shell command in <name> was run`, with the skill's name in place of `<name>`. It means one of the skill's shell commands contains a character the tool doesn't accept.

Diego's remedy is to find that character in the injected commands of his `SKILL.md` and remove it; Claude Code's error reference covers how. He then invokes the skill again.